**Restrictions and bans on a shared user profile**

A restriction or ban placed on a shared user profile applies to the whole group behind it. Under Enterprise Frontier Safeguards (EFS) on Claude Platform, a non-promptable offering can cover many end customers, which are your own customers, with one user profile marked as non-promptable. If that profile is restricted or banned, every end customer it covers is affected, so the risk is shared along with the profile.